**Q: Checking my understanding: in Claude for Manufacturing, a bid that meets three of the four readiness prerequisites is still provisional, and my own sign-off isn't one of the four. Correct?**

Correct on both counts. The `supplier-quote-request` skill calls a bid "ready for buyer review" only when all four prerequisites hold: cost comparable, supplier approved (or requalification named), delivery evidenced, and technical and quality terms accepted. Anything short of that is "provisional", with the open item named, as in *"Valley: provisional, change notification clause not stated"*. Your approval as the buyer is a fifth thing. It is recorded only when you give it, and it is never counted as a prerequisite for itself.